Start and end character positions in a Claude API citation mean that the cited document was plain text. The start, `start_char_index`, counts from 0, and the end, `end_char_index`, is exclusive, so the character at that position is outside the passage. Citations of this shape have the type `char_location`:

```json
{
  "type": "char_location",
  "cited_text": "The sky is blue.",
  "document_index": 0,
  "document_title": "My Document",
  "start_char_index": 20,
  "end_char_index": 36
}
```

`document_index` and `document_title` say which document was used. The passage is also returned in `cited_text`, which adds nothing to the output token count.